**Q: My company isn't in retail, travel, telecom, or entertainment. My understanding is that we can still use the Claude commerce agent pattern. True?**

True. Retail, travel, telecom, and entertainment are the four reference implementations that ship with Anthropic's repository for commerce agents on Claude, and Anthropic calls them starting points. It says the agent pattern isn't limited to any of those industries. A company in another industry would fork the repository like anyone else and own what it builds from it, since the blueprint is an open reference implementation that Anthropic doesn't maintain as a supported product.